**Q: Which Claude model does what inside the Box Agent?**

Box routes work across Claude models by difficulty. According to Anthropic's Box case study, which names the models as Sonnet and Opus without version numbers, Sonnet typically handles the first part of a job in the Box Agent, Box's AI agent. It interprets the user's request, searches Box for relevant source files and assembles the context. File generation often goes to the more capable Opus model. The case study says "typically" and "often," so the split describes the usual routing and not a fixed assignment for every request.